**The pods are up and the connector's been added. How do we run a proper end-to-end test of our MCP tunnel?**

Ask a member of your Claude Enterprise organization to try it from claude.ai. The member locates the connector in their own connector settings and clicks **Connect** to sign in. Once signed in, they ask Claude to use one of the tools that the connector provides.

That tool call is the only check that proves the tunnel's domain and certificate are correct. Be ready at a terminal while they test: on Kubernetes, you confirm the result by searching the `mcp-proxy` log for `request completed` within 2 minutes of the call, and a status of `200` or `202` means the tunnel works.